**The `thinking` block: empty text, meaningful `signature`**

A `thinking` block has empty `thinking` text by default on Claude API models with preserved thinking, such as Claude Fable 5.1, Opus 5.5+ and Claude Haiku 5.5. Its `signature` field carries the reasoning and also records the conversation and model that produced the block. An empty text field therefore does not indicate an empty block. A serializer that skips blocks whose `thinking` text is empty counts as code that filters thinking blocks, even if its author never intended to remove reasoning.